**Annotated listing: the fields of `user.define_outcome` (Claude Managed Agents beta, Python SDK)**

Two calls put a Claude Managed Agents session to work on an outcome, which is a task that gets graded and revised against a rubric:

```python
session = client.beta.sessions.create(
    agent=AGENT_ID,
    environment_id=ENVIRONMENT_ID,
    async_tools={"type": "enabled"},
    title="Financial analysis on Costco",
)

client.beta.sessions.events.send(
    session_id=session.id,
    events=[
        {
            "type": "user.define_outcome",
            "description": "Build a DCF model for Costco in .xlsx",
            "rubric": {"type": "text", "content": RUBRIC_MD},
            "max_iterations": 5,
        }
    ],
)
```

`description` is a string that states the task. The agent works toward it, which is why the listing contains no separate `user.message`; one is normally unnecessary.

`rubric` is required. Its content is Markdown with explicit criteria that can each be graded independently, such as "CSV has a numeric `price` column". The listing passes it inline, with `RUBRIC_MD` holding the Markdown. The other accepted shape points to an uploaded file, `{"type": "file", "file_id": rubric.id}`. That form suits a rubric shared by many sessions: upload it once through `client.files.upload(...)` and cite the file ID each time.

`max_iterations` is the only one of these fields that can be left out. The listing raises it to 5 from its default of 3, and 20 is the ceiling.

Two values are absent from the request because the server assigns them. Once sent, the event is echoed back on the session's event stream carrying an `outcome_id` and a `processed_at`.